**The `tool_results` list as one user turn (Claude API, Python SDK)**

`tool_results` is the list in which the Claude Cookbook notebook "Extended thinking with tool use" gathers the `tool_result` blocks for a single assistant turn from Claude Sonnet 5.5. Once every tool request in that turn has been executed, the list becomes the `content` of one message with the role `user`:

```python
full_conversation.append({"role": "user", "content": tool_results})
```

`full_conversation` is the message history that the next `client.messages.create` call receives as `messages`. The append happens once per assistant turn, after the loop over the tool requests has finished.